Two services at a real-estate listings company both call the Claude Files API. The newer one sends no beta header. The older one, written months earlier, gets successful responses whose shape differs, and a shared parser handles only one of them. The older service still sends this header:

```
anthropic-beta: files-api-2025-04-14
```

That line explains the mismatch. The Files API is out of beta, and requests that still send `files-api-2025-04-14` keep working but get the old beta response shapes. The Skills API behaves the same way: it is out of beta, and requests that send `skills-2025-10-02` succeed and receive the old beta shapes.

To bring both services into line, the developer removes the old header from the older service, since neither API needs a beta header, and checks any parsing code written for the beta shapes.